At a community newspaper, a script streams headline suggestions from the Claude API over raw HTTP and fills a spreadsheet row after each run. The column recording how the reply ended fills correctly, but the token column stays blank. The script's author found the first value inside a nested object and assumed the second would be beside it.

Both values come in the `message_delta` event of the Server-Sent Events stream, at different depths. `stop_reason` is inside `delta`, while `usage` is at the top level of the event, as a sibling of `delta`:

```
event: message_delta
data: {"type":"message_delta","delta":{"stop_reason":"end_turn"},"usage":{"output_tokens":12}}
```

After parsing the `data:` line, the script should read `delta.stop_reason`, which is `end_turn` in this event, and `usage.output_tokens`, which is `12`. Looking for `usage` under `delta` finds nothing, which explains the empty column. For a simple text response, `message_delta` comes after `content_block_stop` and before `message_stop`.